**Q: I want to chart how slow each tool call is in Claude Code. If I walk away from a permission prompt for a few minutes, does that wreck my numbers?**

It doesn't, provided you read `duration_ms` from the input of a `PostToolUse` hook, which Claude Code runs after a tool completes. That field holds the tool's execution time in milliseconds, and it excludes both the time spent in permission prompts and the time spent in `PreToolUse` hooks, the hooks that run before a tool call. A value such as `"duration_ms": 12` means the tool took 12 milliseconds to execute.

The field is optional, so write your script to cope with input in which `duration_ms` is missing.